**Which OAuth endpoints can live on a tunnel hostname**

A browser cannot open an MCP tunnel hostname, since such hostnames take connections from Claude alone. This decides where each OAuth endpoint belongs when Claude Enterprise members sign in to a tunneled MCP server. Endpoints that Claude itself contacts can be on a tunnel hostname or be public: these are the token endpoint, the metadata, and the dynamic client registration endpoint if one is used. The endpoint that the member's browser visits, the authorization endpoint, has to be publicly reachable or sit on a corporate network the member's device is connected to.